**Reaching a connection that your database never recorded**

Stored IDs can fall behind: a customer might have made a newer Linked billing connection to your app since you last saved an `ocon_…` value. Revoking by that saved ID ends only the connection it names. To end all of your app's connections for the customer, including the unrecorded one, identify the profile instead. Put `user_profile_id` in the body sent to `https://auth.claude.com/v1/oauth/revoke`, and leave `connection_id` out. Your app's client authentication is still required. Claude Platform OAuth, which provides this endpoint, is in beta.